Claude Haiku 5.5, with effort set to `medium`, passed 91% to 93% of attempts across three runs of an Anthropic-internal set of 79 scripted agent tasks run as Claude Managed Agents sessions. Claude Haiku 4.5 passed 63% in a single run of those tasks. An attempt counted as a pass only when the grader, Claude Sonnet 4.6, marked every line of the task's checklist as met. The two models were compared as served, so their settings were not equal.